For a radio-drama scripting tool, a developer wrote a loop that requests one short scene fragment at a time, just so that writers see steady movement. He would prefer a single long request that he can read piece by piece.

The Claude API TypeScript SDK offers this through `client.messages.stream(...)`. Its return value is a stream, assigned straight to a variable. The asynchronous part happens in a `for await` loop, which yields events one after another:

```typescript
const stream = client.messages.stream({
  model: "claude-opus-5-6",
  max_tokens: 64000,
  messages: [{ role: "user", content: "Write the lighthouse scene" }],
});

for await (const event of stream) {
  console.log(event.type);
}
```

Every event announces its kind in `event.type`. For example, `content_block_start` marks the opening of a block of content, and `content_block_delta` carries an increment of it. His handler can branch on that field in place of the fragment loop.